A bioinformatics engineer at a small biotech wants to know which file governs the final polish of the trial forecast reports her team reads. In Anthropic's anthropics/life-sciences GitHub repository, the file is `clinical-trial-forecast/prompts/copyedit_section.md`, a prompt of the Clinical Trial Forecast skill. It casts Claude as copy editor for one part of a report, with the goal that a specialist can read the part in ten minutes and trust every number.

The file is a template. Its placeholders include `{{style_guide}}`, `{{report_kind}}`, `{{indication}}`, `{{asset}}`, `{{audience}}`, `{{title}}` and `{{section}}`. The style guide is inserted at the very top, under this line:

```
READ FIRST — the style guide below overrides any conflicting instruction in this prompt.
{{style_guide}}
```

So if she finds a rule in the style guide that contradicts the prompt, the style guide wins.